A group leader at a small biotech has settled on a direction but has no written plan for the day her main assumption breaks. Page 2 of the Parameter Strategy Document, the template in the Parameter Fixation Strategy skill from Anthropic's bio-research plugin, is laid out for that.

It opens with one core fixed parameter, the project choice to keep, and gives three entries for it: the rationale, the scientist's advantage (expertise, access or passion), and what it enables. Next comes a list of parameters that should float, meaning they could change, each with a note on how to explore alternatives.

Under "If Core Assumptions Fail," the template has two scenarios. Each names a specific failure mode, states which parameter to unfix, and gives two alternative configurations, so she has other options written down before trouble arrives.